For long unattended audits and doc-heavy work, one unnamed customer said they would replace their current setup, on the condition that the new model runs at high effort. Alongside that, the customer noted that the model corrected itself, was honest about gaps, and kept going to real completion rather than halting at a checkpoint that merely looked plausible. The assessment followed a 10–12 hour security audit by Claude Fable 5.2 and is quoted on Anthropic's solutions page for AI agents.